A response streamed from the Messages API does not come as one finished object. It comes as many small JSON messages in sequence, and every one of them carries a `type`, such as `content_block_start`, `content_block_delta` or `content_block_stop`. These messages are called server-sent events. A Python app receives them by making its request with `client.messages.stream(...)` in place of `client.messages.create(...)`.